To have a Java program receive Claude's messages one by one while tool calls are executed automatically, build a request with the `MessageCreateParams` class from the beta package `com.anthropic.models.beta.messages`, add each `BetaRunnableTool`, and pass it to `client.beta().messages().toolRunner(...)`. The Claude API Java SDK returns a `BetaToolRunner`, the beta tool runner, which works in `for (BetaMessage message : runner)`. The variables `getWeather` and `calculateSum` below hold tools defined beforehand.

```java
import com.anthropic.helpers.BetaToolRunner;
import com.anthropic.models.beta.messages.MessageCreateParams;

MessageCreateParams params = MessageCreateParams.builder()
    .model(Model.CLAUDE_OPUS_5_6)
    .maxTokens(1024)
    .addUserMessage("What's 15 + 27?")
    .addTool(getWeather)
    .addTool(calculateSum)
    .build();

BetaToolRunner runner = client.beta().messages().toolRunner(params);
for (BetaMessage message : runner) {
    IO.println(message);
}
```